**Why use a browser or desktop agent at all?**

*I've wired Claude to plenty of REST endpoints over the years. What do the browser and computer toolsets add that my integrations don't already cover?*

They cover the applications that give you nothing to integrate with. When software has no programmatic interface, there is no endpoint to call, so the agent has to work the application itself. The browser and computer toolsets, beta classes in Anthropic's Python and TypeScript SDKs, let you build that kind of agent. If the application is reached through webpages, Claude works it in a web browser with the browser use tool. If it lives on a desktop, Claude uses the computer use tool, receiving screenshots and acting with the mouse and keyboard.